A traveler who needs an airport room tonight and one who is reserving a resort or wellness retreat weeks in advance are both within the stated range of the same Claude plugin. Those two cases, the last-minute stay and the trip arranged well ahead, are the examples that the Claude marketplace listing for DirectBooker uses to show which trips the hotel plugin is meant for.